"Make it theirs" is the final step of Anthropic's launch-your-agent skill for Claude Code. If the agent is scheduled, Claude creates its Claude Managed Agents deployment, using only relative dates in `initial_events`, and performs a manual `run` test. Eval results are recorded per agent version. Next directions, the plan for later versions, are finalized, and they include the entry "re-run evals before promoting any new agent version to the deployment".